# In beta, out of beta, and one call in between

The status of an API on Claude Platform decides whether a request needs a beta header, a dated value sent in the `anthropic-beta` HTTP header. Three APIs that an agent developer often uses together show how status translates into practice.

**Still in beta.** Claude Managed Agents, the product in which Anthropic runs the agent loop and provisions a container for each session, is a beta product, and beta headers are what switch its features on. A developer working through the Anthropic SDK rarely types these values, since the SDK attaches the required ones itself.

**Out of beta.** The Files API and the Skills API have both left beta, so neither needs a beta header. Their former values are still accepted, with a side effect:

| API | Former header | Result of still sending it |
|---|---|---|
| Files | `files-api-2025-04-14` | The request works and returns the old beta response shapes |
| Skills | `skills-2025-10-02` | The request works and returns the old beta response shapes |

A successful status therefore does not show that a client has moved off the beta format. The headers on the outgoing request do.

**In between.** One Files API call keeps a beta requirement. When `files.list` is filtered by `scope_id` to return the files of a single Managed Agents session, the request must carry `managed-agents-2026-04-01`. The value belongs to Managed Agents, and the retired Files header plays no part in it. This listing is also the exception to the rule that SDK users leave Managed Agents headers alone: on a `client.beta.files.list` call with `scope_id`, the developer supplies `managed-agents-2026-04-01` by hand.